Clearing thinking blocks invalidates the prompt cache at the point where they are removed, so a Claude API application that ranks cache hits above free context space should clear none of them. The way to request that is a context editing entry in `context_management["edits"]`, sent with the beta `context-management-2025-06-27`. Its type is `clear_thinking_20251015`, the thinking block clearing strategy, and its `keep` value is the string `"all"`:

```python
{"type": "clear_thinking_20251015", "keep": "all"}
```